**Asking Claude to fix only what failed**

When a compiled moderation ruleset fails validation, the follow-up message begins "Fix ONLY these problems: " and continues with the validator's findings serialized as JSON. Claude's previous reply is added to the conversation ahead of that message, and the total number of rounds is capped at `max_repair_rounds + 1`.

```python
for round_no in range(max_repair_rounds + 1):
    doc = _parse_json_reply(claude_reply(messages))
    problems = validate_document(doc, schema, context_schema)
    if not problems:
        return doc, attempts
    messages += [assistant(reply), user("Fix ONLY these problems: " + json.dumps(problems))]
```

This Python excerpt is what the Claude Cookbook content moderation guide calls the repair loop, found in `pipeline.compile_policies`.